To show `auth.claude.com` that a request really originates from your Sign in with Claude (beta) app, your server can present a signed token with a brief lifetime. The token comes from an identity provider such as AWS, Google Cloud, or Kubernetes. Other OpenID Connect (OIDC) providers can serve as the federation issuer too, on the condition that you can set the token's audience. This JWT is called a client assertion.